`anthropic-beta: thinking-binding-controls-2026-08-01` is a beta header that covers both Messages requests and token counting on the Claude API. With it, a token counting request may include `prefix_mismatch_behavior`, the setting for a thinking block that fails the prefix check because earlier content changed after Claude produced the block. The value `"drop_block"` tells the API to drop invalid blocks rather than return the 400 error.

```json
{
  "thinking": {
    "type": "adaptive",
    "block_binding": {
      "prefix_mismatch_behavior": "drop_block"
    }
  }
}
```